**The interview prompt in Claude Code**

An interview prompt asks Claude in Claude Code to question you until it can write a specification. It suits cases where you don't yet know exactly what you want.

```text
I want to add rate limiting to the public API but haven't thought it through yet. Interview me until you could write the spec, then write it to SPEC.md.
```

Claude responds with multiple-choice questions about the undecided parts, here per-user versus per-key limits, what happens to requests over the limit, and what is out of scope. The questions continue until the answers add up to a spec.